**I run models in spreadsheets all day, and a colleague said Anthropic's "Advancing Claude for Financial Services" webinar actually shows Claude working with Excel instead of just talking about it. Is that right?**

Your colleague is right. The on-demand webinar "Advancing Claude for Financial Services" on claude.com includes live demonstrations, and native Excel workflows are one of the three areas demonstrated. The other two are real-time market intelligence and autonomous execution capabilities. Anthropic frames these demos as a chance to see Claude's specialized financial intelligence and capabilities in action, applied to actual challenges that teams across the financial services industry face. The session also has speakers from financial institutions, so the demonstrations are one part of it.